Many Claude API requests may send the same long system prompt, and that text can be cached for reuse across them. Write `system` as a list of text blocks and mark the final one. Tool definitions are included in the cached prefix too, since the render order is `tools` -> `system` -> `messages`. The marker that creates this prompt caching breakpoint is `cache_control` with the type `ephemeral`:

```json
"system": [
  {"type": "text", "text": "<large shared prompt>", "cache_control": {"type": "ephemeral"}}
]
```